An independent researcher produces fresh assay results every day. He would like an AI agent to look at that data, not only at published papers, and he wonders whether a scientist working alone could get access.

At the time of Anthropic's case study, FutureHouse described both as plans for its Claude-powered platform. "Our next frontier is taking experimental data as it's generated and analyzing it as part of the agentic loop," said FutureHouse's Skarlinski. The vision included automating code generation, data visualization and hypothesis refinement based on experimental results. That expansion requires advanced multimodal capabilities, especially for understanding scientific graphs and processing experimental data. On access, FutureHouse planned to make its platform publicly accessible, with usage limits for individual researchers.